A skill that receives a determination from another skill must be able to see whether it is approved or still a draft, and it must not have to deduce that from surrounding context. Claude for Manufacturing, a plugin in anthropics/claude-plugins-official, handles this by having the contract record the approver and the time of approval wherever a chain gates before the handoff. This is the eighth handoff contract rule, "Approval state is part of the payload, not an assumption."